The chart digest of a Helm install of the Claude Enterprise MCP tunnel stack can be recovered if it's lost. MCP tunnel releases is the place to find the installed version and the digest that goes with it. There is also a second way forward for an operator in this position, which is to upgrade the install to a new release.